Three months is the shortest default age allowed before a freshness reminder, a prompt to verify that a community skill's reference material is current. It applies to the unknown category, as skills that declare no freshness are handled with caution. The longest, 24 months, covers stylistic material such as house style and formatting templates. Between them sit 12 months for procedural content, on the reasoning that court rules and procedures move more slowly, and 6 months for regulatory content, where regulators update often and enforcement priorities shift. These four defaults are defined in the cold-start-interview skill of the Legal Builder Hub plugin in anthropics/claude-for-legal.